**`/tasks` shows a subagent's model**

The `/tasks` command in Claude Code tells you which model a subagent is running on. Claude Code names the model on the subagent's row, and when an effort level is set for that subagent, the row includes the level as well. Seeing this information requires Claude Code v2.1.242 or later.

```text
/tasks
```